A developer at a fitness-coaching company is writing the code that produces a signed token for their embedded Zoom video feature. He has two values from the portal and cannot remember which goes inside the token and which is used to sign it.

For Zoom SDK apps, the Zoom plugin's Marketplace reference names two credentials. The plugin is a partner-built Claude plugin in Anthropic's knowledge-work-plugins repository, and it assigns them these roles in the JWT (JSON Web Token):

- **SDK Key** is used in the JWT payload.
- **SDK Secret** is used to sign the JWT and must be kept secret.

He therefore puts the SDK Key in the payload, signs the token with the SDK Secret, and does not expose the secret. The pair is listed under **App Credentials** in the Zoom App Marketplace app configuration.